How a maker of asphalt shingles, sold mostly for homes, puts AI and Claude to work is the subject of an Anthropic "Voice of the CEO" customer story. The executive interviewed is David Humphreys, who holds the titles of Chairman and CEO. His company runs plants across the country, has its headquarters in Galena, Kansas, and had 82 years of shingle making behind it when the interview appeared. That company is TAMKO Building Products.